A quiz-building app runs a manual loop in which Claude passes question sets to a tool as streaming arguments. When a set arrives broken, the app drops it and the conversation stalls.

Broken input is possible because `eager_input_streaming` removes the Claude API's buffering and validation. If validation fails and the client still holds the `tool_use` block, it can answer that block. This holds in a manual loop after `finalMessage()` (TypeScript) or `get_final_message()` (Python), and with raw SSE. The client skips the tool and returns the raw text as an error result, so Claude can retry:

```json
{
  "type": "tool_result",
  "tool_use_id": "toolu_01...",
  "is_error": true,
  "content": "{\"INVALID_JSON\": \"<the unparseable input you received>\"}"
}
```

The `INVALID_JSON` wrapper should be built with a JSON library, not string concatenation. The library escapes any quotes in the bad input.